A chat app that gives every conversation its own Managed Agents session can use the session list as its sidebar and do without a database. One sample in the anthropics/claude-quickstarts GitHub repository is built this way: a Next.js app where a spreadsheet analyst agent runs inside each session while assistant-ui handles all rendering. That sample is the assistant-ui × Claude Managed Agents quickstart, found in the folder `managed-agents/assistant-ui`.